**We run on Claude Models on Google Cloud (Anthropic managed). I copied a curl example for the Activity Feed that points at `api.anthropic.com` and sends `x-api-key`. Should I just go get a Compliance Access Key and run it as is?**

No, that example shows the direct setup, where a Compliance Access Key or an Admin API key goes in the `x-api-key` header. On Claude Models on Google Cloud (Anthropic managed), requests to the Compliance API Activity Feed, the log of activity across your organization, use that platform's base URL and that platform's credentials instead of a key.

Claude Platform on AWS follows the same rule. If a teammate reads the feed from there, they also swap in the platform's base URL and its credentials.